When a sandbox is enabled on Linux or WSL and fails to start, an app on the Claude Agent SDK for TypeScript 0.3.341 or later is told about it. Apps using `stream-json` output find the notice among the conversation's messages. All others should look for a line on stderr. Release 0.3.341 introduced this sandbox warning for those two platforms.